For a `model_group` (a set of models sharing rate limits), Set Workspace Rate Limits in Claude Platform's Rate Limits API can set three kinds of limit. The request limit is `requests_per_minute`. Per-minute token limits are `input_tokens_per_minute`, `output_tokens_per_minute`, `input_tokens_per_minute_cache_aware`, and `tokens_per_minute`. The daily token limit is `tokens_per_day`. Fast mode types are also accepted where the list endpoints show them for your organization. Setting workspace limits isn't available on Claude Platform on AWS.